# Two reasons to upgrade axt-verify, compared

`axt-verify` is Anthropic's open-source verifier for the Access Transparency transparency log (beta). Two kinds of change to the log call for a newer release, installed with Go 1.27 or newer:

```bash
go install github.com/anthropics/axt-verify/cmd/axt-verify@latest
```

## Reason 1: a signing key rotation

Each release has log signing keys built in. Anthropic posts a planned rotation and its switch date with the published key fingerprints at least 30 days ahead, and you move to the release carrying the new key on that date.

Checkpoints you already have remain usable. A saved checkpoint (the log's signed commitment to its entries) is still a valid starting point, because the append-only proof does not depend on which key signed it. Archived checkpoints continue to verify since earlier keys remain in the verifier key set. One flag changes: a file written by `--save FILE` is normally replayed with `--from FILE`, which makes the log prove it still extends that checkpoint, but an archive signed by a retired key goes in with `--from-trusted`.

## Reason 2: a new leaf version

A leaf version says which fields a log entry commits to. A release unable to rebuild a version exits `1` for each event of that version, reporting that the inclusion proof does not reproduce the signed root hash. That resembles tampering. If all new events fail like this simultaneously and your release is behind:

1. Make a copy of the state file.
2. Store that copy together with the failing output.
3. Run the newest release using the original `--state` file.

The failures clear when the release rebuilds the version. If they stay, or if you were on the newest release from the start, report a security finding.